# How to Set Up and Configure the Zoom Video SDK UI Toolkit

These steps follow the pre-built video UI guide in the Zoom plugin, a partner-built plugin in Anthropic's knowledge-work-plugins repository. The UI Toolkit supplies a ready-made video conferencing interface for web apps.

**1. Install with React 18.** The guide says the toolkit needs React 18 specifically; versions 17 and 19 are not the required version.

```bash
npm install @zoom/videosdk-zoom-ui-toolkit
npm install react@18 react-dom@18
```

**2. Import the stylesheet.** Without `videosdk-zoom-ui-toolkit.css` the interface appears unstyled. The guide's React example loads it this way:

```javascript
await import('@zoom/videosdk-ui-toolkit/dist/videosdk-zoom-ui-toolkit.css');
```

**3. Switch features on or off.** The session config contains a `featuresOptions` object with one entry per feature. The guide shows the keys `preview` (a device check before joining), `video`, `audio`, `share`, `chat`, `users`, `settings`, `virtualBackground`, `recording`, `caption` and `theme`. Two of them, `recording` and `caption`, require a paid plan.

**4. Set the look.** `theme` accepts `enable` plus a `defaultTheme` of `'light'`, `'dark'`, `'blue'` or `'green'`. `virtualBackground` accepts `enable` plus a `virtualBackgrounds` array, where each object has a `url` and a `displayName`.

```javascript
featuresOptions: {
  video: { enable: true },
  virtualBackground: {
    enable: true,
    virtualBackgrounds: [
      { url: '/bg1.jpg', displayName: 'Office' }
    ]
  },
  recording: { enable: false },
  theme: { enable: true, defaultTheme: 'dark' }
}
```

**5. Clean up on unmount.** When the component that hosts the video leaves the page, always call `destroy()`; the guide warns that this prevents memory leaks. Its React example closes the session first:

```javascript
uitoolkitRef.current.closeSession(containerRef.current);
uitoolkitRef.current.destroy();
```